**Q: I'd rather not wire up refusal fallback by hand. Can Claude Code do it in my repo?**

It can, through its `/claude-api` command. Enter this in Claude Code:

```text
/claude-api add client-side fallback to this project, as https://platform.claude.com/docs/en/build-with-claude/refusals-and-fallback/client-side-fallback describes
```

What you're asking it to add is client-side fallback, a beta feature of the Claude SDKs. It is middleware set once on the SDK client, and it retries a refused request on the next model in a list you choose. It handles calls to the SDK's beta Messages methods and is available only on the Messages API, so it doesn't apply to Managed Agents.